**Q: We agreed on something in an MCP meeting, and later someone argued on GitHub that it wasn't "really decided." Who sets the rules for what counts as decided?**

That question belongs to the MCP Governance Working Group. Its scope includes an area called Decision Recording, which has three parts: defining what counts as a project decision in the Model Context Protocol project, defining who ratifies it, and defining how it is recorded. The recording part spans meeting notes, GitHub Discussions, and the SEP record, the record of proposals that go through MCP's SEP process. Whether an agreement reached in a meeting amounts to a project decision is therefore the sort of thing the group's definitions are meant to cover. You can raise the concern in `#governance-wg` or at the group's monthly working session.